**Q: I'm short on time. Can I just give Claude Tag's Google Cloud identity Editor on the project and tighten it later?**

Don't. Google Cloud's basic roles **Owner**, **Editor**, **Admin**, and **Writer** all include two permissions that a Claude Tag Google Cloud identity connection shouldn't have. `iam.serviceAccounts.actAs` lets Claude attach a service account to a workload it can create, and `aiplatform.customJobs.create` lets it run a custom training job. Either can let Claude run its own code as a service account, and that code could obtain a Google credential that works outside Claude.

None of those four roles belongs on the federated identity, nor on the service account if Claude acts as one. Grant only the specific roles Claude's work requires.